**`permissionDecision` in Claude Code `PreToolUse` hooks**

`permissionDecision` is the field a Claude Code `PreToolUse` hook uses to control whether a tool call goes ahead. It lives inside a `hookSpecificOutput` object, unlike the top-level `decision` field other hooks use. It takes four values. `"allow"` skips the permission prompt, with some exceptions. `"deny"` prevents the call. `"ask"` prompts the user to confirm. `"defer"` ends the turn so the tool can be resumed later, and requires non-interactive mode with the `-p` flag.

```json
{
  "hookSpecificOutput": {
    "hookEventName": "PreToolUse",
    "permissionDecision": "ask"
  }
}
```